**Do I need refresh token storage, rotation and revocation on my authorization server just for agents from Claude Managed Agents? Hoping the answer is no.**

It's no. With workload authorization grants, which are in beta and available by request, your authorization server shouldn't issue a refresh token at all. A grant is a short-lived JWT that Anthropic signs to identify an agent and its organization, and your token endpoint exchanges it for an access token. When Anthropic needs a renewed access token, it signs a new grant, and your endpoint verifies that grant like any other. Your part in renewal is to always return `expires_in` with the access token, so that Anthropic can renew it before it expires.